# Where workload authorization grants stop

Workload authorization grants (WAG) are a beta feature of Claude Managed Agents. A `wag` credential in a vault lets an agent reach an MCP server under its own identity. Several things lie outside what the feature supports.

**Reachable servers.** The `mcp_server_url` can't point to an MCP tunnel. It must use the default port and a public ASCII hostname with no trailing dot, and it can't embed a username or password. A URL such as `https://user:pass@mcp.example.com:8443/mcp` breaks two of those rules.

**In-place edits.** Only `display_name` and `metadata` can be updated (`DisplayName` and `Metadata` in C# and Go, `displayName` in Java and PHP). The `auth` object (`Auth` in C# and Go) is fixed. To alter one of its fields, note the current values, archive or delete the credential, then create another.

**Validation without a session.** Managed Agents has a validation endpoint for OAuth credentials, but `wag` credentials aren't supported by it. Test with a session instead, and where the MCP server has logs or a dashboard, check there that the call is attributed to the expected agent.

**Data handling programs.** WAG isn't eligible for zero data retention (ZDR); the exception is self-hosted Managed Agents under Legacy ZDR. It isn't eligible for HIPAA either, like every Managed Agents sub-feature. Because sessions are stateful resources, their transcripts stay until you delete them. The endpoints covered by these terms are `/v1/agents`, `/v1/sessions` and `/v1/environments`.